The Stripe plugin from Anthropic's plugin marketplace is the companion to the Claude Tag Stripe connector. The connector gives Claude access to Stripe, and the plugin lets Claude know how to call the Stripe API. Admins should pair the two. The plugin is added on the **Skills and plugins** tab of the Claude Tag admin settings, at `https://claude.ai/admin-settings/claude-tag?access=plugins`.